The `/pre-meeting` skill in Anthropic's Claude for Financial Advisors plugin delivers its prep document as markdown first. Claude is told not to create a .docx or .pdf, which go through the docx skill, unless asked, because those formats are materially slower. A converted file keeps each research-platform article's title as a link to its `source_url`, as the markdown has it. Before generating the conversion, Claude confirms whether it should cover the latest analysis only or everything in the session, asking once and only where there is real ambiguity.